**Our Elasticsearch-style backend already ran the query. Now what?**

*I have the hits in hand before I ever call the Claude Messages API. Building a tool for Claude to fetch them again seems wasteful.*

Skip the tool and send the hits as `search_result` blocks directly in the user message. These blocks hold your text along with a `source` and `title` for citation. Top-level delivery is a good match for four situations: content that your own search infrastructure pre-fetched (your case), results cached from earlier queries, content obtained from an external search service, and testing and development. Returning results from a custom tool is the choice for dynamic retrieval, where content is fetched at runtime. Citations are off by default, so set `"citations": {"enabled": true}`. Managed Agents takes these blocks only in tool results.